An invoiced organization, one that Anthropic bills by invoice, gets a shorter path for its Sign in with Claude OAuth app (beta). The app is live as soon as it's published in the Claude Console. Later changes don't go to review either, although a new name, logo, or homepage would send other organizations' live apps back to review.